**Decision Guide: Model Choice, Spending and Planning Horizon, According to Three CTOs**

An engineering leader adopting AI faces choices about money, models, timing and infrastructure. The CTOs of Shopify, Uber and Ramp each spoke to these on Office Hours with Boris Cherny, an interview series on claude.com. Their positions reflect their own companies' experience.

**If the question is where the AI budget should go,** consider the rule from Shopify CTO Mikhail Parakhin: save money on production by using cheaper models, and invest in development. In the same conversation he described a prediction system that Shopify built to help merchants be more successful.

**If the question is whether one model should handle everything,** look at Uber. CTO Praveen Neppalli Naga named matching each task to the right Claude model as one of three steps in Uber's adoption, alongside starting with a few small experiments and having the best engineers coach others. His episode reports that an AI reviewer sees 90% of the 65,000 diffs, or code changes, that Uber ships each week.

**If the question is which capabilities to design for,** Ramp CTO Rahul Sengottuvelu aims ahead of the present: "We've tried to build for what comes three to six months down the line, because when you're building for what's available today, it might already be too late by the time you ship."

**If the question is whether existing systems will cope,** Naga's answer for Uber was no. "We spent the last 10 years building infrastructure based on human volume," he said. "It's not going to scale for the volume of agent diffs that's going to follow."